`Anthropic.Models.Beta` in C# and `client.Beta` in Go are where nearly all of the removed one-value enums lived. In Claude API C# SDK v13 and Go SDK v2, both for API version `2026-10-21`, these single-member enums typed the required `Type` of beta resources: Agents, Deployments, Deployment Runs, Dreams, Environments, Memory Stores, Sessions, User Profiles, and Vaults. Such a `Type` is now a `JsonElement` filled in by the constructor in C#, and a type from the `shared/constant` package in Go. `TextBlockParam.Type` already worked that way in both languages.